**`scan_invalid_archive`, `scan_did_not_finish`, `scan_unavailable`, `null`: a short glossary**

These are the values that `reason` takes in the Plugins API when the content scan of a plugin version has `status` `errored`.

- `scan_invalid_archive`: the scan refused the version's archive or could not process it.
- `scan_did_not_finish`: the scan stopped short of finishing, or its result is no longer available.
- `scan_unavailable`: the scan could not run, or its result is unavailable at the moment.
- `null`: a compliance configuration, such as customer-managed encryption keys or zero data retention, prevented the scan.

Requests that send the `ce-plugins-2026-09-01` beta receive these names with hyphens instead of underscores.